**Why `tool.to_dict()` and not `tool_to_dict(tool)`**

A standalone function such as `tool_to_dict(tool)` takes an instance of an SDK class as its single clear primary argument, and in Anthropic's Python SDK that shape should be written as a method instead:

```python
tool.to_dict()
```

Placement matters for shared helpers as well. If the only callers are classes with a common base, the helper goes on that base as a private method. The two rules are listed under "Functions and methods" in the CLAUDE.md contributor guide of anthropics/anthropic-sdk-python.